Financial analysis, earnings estimates and investment research are the three areas of work that one Claude marketplace listing says it will enhance. It claims to do so by connecting Claude to global prices, fundamental analysis, earnings estimates and research insights from FactSet, and it calls this data both trusted and institutional-quality. The listing that makes these claims is FactSet AI-Ready Data.